An ID of the form `tdst_...` identifies a telemetry destination in the Claude API, a target that the API sends spans to. To say which destination should be permanently deleted, a caller places that ID at the end of the URL in `DELETE /v1/organizations/telemetry_destinations/{destination_id}`. This string is the `destination_id` path parameter, the single path parameter that the beta Delete a Telemetry Destination endpoint takes.